A dental supply wholesaler's order-status agent was caught doing something it shouldn't, and Yusuf switched off two of its tools before lunch. He was about to close the incident when a colleague asked about the conversations that had opened the day before.

The colleague was right to ask. In Claude Managed Agents, changing the configuration of an agent that risk detection flagged does not alter sessions that already exist. Each one keeps the tools it had when it started, including the two that Yusuf removed.

His remaining work goes session by session. He interrupts any session that is running, and then makes one of two choices for each of the agent's sessions: update its tools, or archive it. Archiving is permanent, and an archived session can lose its files, so he updates the tools on any session whose files the wholesaler still needs.